Anthropic's reporting and removal options for Claude give people ways to control their content and personal information. They serve two groups. Site owners can control what shows up in Claude outputs that use web search, meaning answers for which Claude searched the web. Users and members of the public can report problematic content, whether another user shared it publicly or it arrived in a Claude output that they received. Each type of concern has its own reporting instructions, so the right route depends on who is acting and where the content appears.